"How do you encode in-the-room judgment that veteran reps have developed through years of experience?" asked Britt DeJohn, SVP of Operations at Impel. The automotive AI company records every dealer-facing call, so it had Claude work through over 150 thousand Gong calls along with all of its Salesforce instance. Chief of Staff Benjy Kest said even a 20-person team could not reasonably have covered that much data in two months. The result, described in Anthropic's case study, is Impel's dealer roleplay agent, on which reps rehearse difficult conversations before meeting dealers.